The `model_fallback` key, nested under `inference` in the settings file of a self-hosted Claude Managed Agents server, is the fix for one specific gateway problem. A model gateway named in `ANTHROPIC_BASE_URL` might refuse the server-side fallback field or header. When that refusal makes every turn fail, set the key to `false`, then restart your servers:

```yaml
inference:
  model_fallback: false
```